**I'm new to Linux and the sandbox in Claude Code is giving me errors. Where should I begin? Also, once it starts fine, is it good for the whole session?**

Begin with two packages. On Linux and WSL2, install `bubblewrap` and `socat` before you try any other fix for Bash sandboxing startup or mid-session errors. Bash sandboxing is the Claude Code feature that runs Claude's shell commands in a sandbox, restricting where they can write and which websites or servers they can reach. As for your second question, a clean start is no guarantee. Sandboxing can fail when Claude Code starts, and it can also stop working later in a session. Once both packages are installed, move on to the fix for the specific message you see.